**`Anthropic::FoundryClient` and uploads**

`Anthropic::FoundryClient`, the Anthropic Ruby SDK client for Claude in Microsoft Foundry, does not stream file or skill uploads. It holds the upload in memory while sending it. The cause lies on the platform side: Microsoft Foundry requires a `Content-Length`. Account for that memory use when your Ruby process uploads files or skills through this client.